Seeing Stripe in Claude's list of accessible services is the sign that a Claude Tag connection to Stripe is live. To get that list, an admin asks `@Claude what can you access from this channel?` The question should be sent in a new thread, and the channel must be one where the Stripe connector is on. This is the verification step after saving the connector.